**Apart from a duplicate plugin name, what else produces a 409 when creating a plugin, and which ones should I retry?**

The Claude Enterprise Plugins API has two more on `POST /v1/organizations/plugins`. `skill_name_taken` appears when the plugin is headed for the library marketplace and contains a skill whose name matches an organization skill. The fix is a change on your side: rename the skill, or remove the organization skill in claude.ai. The other `409` carries no `error_code`. Either an upload with the same name to the same marketplace is still in progress, or the name is held by a plugin this API doesn't list. Retry that one with backoff. If it keeps failing for more than a few minutes, change the manifest `name` and upload under that.